Once Claude has called a tool, continuing toward the answer means resending all you sent before plus two new messages. Keep `model`, `max_tokens`, `tools` and the user's question. Append Claude's returned `content` under the `assistant` role, then the tool's output under `user`. The resulting body is the second request of the Messages API tool loop, and its appended messages look like this:

```json
[
  {
    "role": "assistant",
    "content": [
      { "type": "thinking", "thinking": "", "signature": "EosnCkYICxIMMb3L" },
      {
        "type": "tool_use",
        "id": "toolu_01T1x1fJ34qAmk2tNTrN7Up6",
        "name": "get_weather",
        "input": { "city": "San Francisco" }
      }
    ]
  },
  {
    "role": "user",
    "content": [
      {
        "type": "tool_result",
        "tool_use_id": "toolu_01T1x1fJ34qAmk2tNTrN7Up6",
        "content": "Morning fog, then sun. High of 64°F, wind 15 mph."
      }
    ]
  }
]
```